A newly called tool should get its first result without delay, even when Claude also asks to pause in the same response. If the application postponed its reply until a slow job finished, that first result would be postponed too. For this reason, an async tool loop on the Claude Messages API responds immediately to all calls in a response that combines `wait`, the tool Claude uses to await late results, with any other tool.